# How to turn a table-heavy PDF into images for Claude Haiku 5.5 (Python)

Traditional PDF parsers have a hard time with documents that are full of tables, such as financial statements. The Claude Cookbook recipe "Using Haiku as a sub-agent" avoids parsing altogether: it renders each page as a PNG, encodes it in base64, and gives the images to Claude Haiku 5.5. These are the steps.

**1. Install and import.** In a notebook, run `%pip install anthropic IPython PyMuPDF matplotlib`. PyMuPDF is the PDF library, and it is imported under the name `fitz`. The Claude API client comes from the Anthropic Python SDK.

```python
import base64
import io
import fitz
from anthropic import Anthropic
from PIL import Image

client = Anthropic()
```

**2. Define the converter.**

```python
def pdf_to_base64_pngs(pdf_path, quality=75, max_size=(1024, 1024)):
    doc = fitz.open(pdf_path)
    base64_encoded_pngs = []
    for page_num in range(doc.page_count):
        page = doc.load_page(page_num)
        pix = page.get_pixmap(matrix=fitz.Matrix(300 / 72, 300 / 72))
        image = Image.frombytes("RGB", [pix.width, pix.height], pix.samples)
        if image.size[0] > max_size[0] or image.size[1] > max_size[1]:
            image.thumbnail(max_size, Image.Resampling.LANCZOS)
        image_data = io.BytesIO()
        image.save(image_data, format="PNG", optimize=True, quality=quality)
        image_data.seek(0)
        base64_encoded = base64.b64encode(image_data.getvalue()).decode("utf-8")
        base64_encoded_pngs.append(base64_encoded)
    doc.close()
    return base64_encoded_pngs
```

**3. Read what it does.** The call `fitz.open` opens the file, `load_page` fetches one page, and `get_pixmap` renders that page. `Image.frombytes` converts the rendered pixmap into a PIL image in RGB mode. Only an image wider or taller than `max_size` is shrunk, and the default limit is 1024 by 1024. The PNG is written to an in-memory `io.BytesIO()` buffer instead of a file, then encoded and decoded into a UTF-8 string.

**4. Use the result.** The function returns a list holding one base64 string for every page, in page order, ready to be passed to Haiku as images.